# Same thread, new thread or new message: where to mention Claude Tag next

When Claude Tag (Claude in Slack, called with `@Claude`) doesn't act on a request, the right place to try again depends on what you saw.

**Stay in the same thread if the request is queued.** A message beginning "Still waiting for available capacity" asks for a few minutes of patience. Extra context goes in an @-mention in that thread, since a new thread only lines up a second session behind the first. Tell your Claude admin if several more minutes bring no start.

**Retry in the same thread if startup failed.** "Session failed to start: the session container never connected — please try again" means the session didn't start at all. The failure is usually temporary, so mention Claude there again, and ask an admin if it repeats.

**Start a new thread if the channel became shared.** The notice "This channel is now shared with another organization through Slack Connect, so this thread's earlier session can't continue here" appears when Claude was working in the thread before the channel was opened to another company. Mention `@Claude` in a new thread.

**Send a new message if you added the mention by editing.** Claude picks up mentions only from new messages. An edit that inserts `@Claude` triggers nothing.

**Mention Claude again if a channel check failed.** Organizations that restrict Claude in channels with guests, which is the default, have each channel checked for guests before Claude replies. "Couldn't check this channel just now. Please try again in a moment." means that check briefly failed, and it usually passes on the next try. A channel that hits this repeatedly is a matter for your admin.